To link 1Password with Claude Desktop on a Mac directly, go to **Settings > Connectors**, found under **Customize**, and click "Connect" beside 1Password. Setup can also begin from a Claude Desktop banner displayed when 1Password is detected, or from an in-chat prompt shown when a task calls for a login. All three paths assume the requirements are already met, and each one sets up 1Password for Claude, a beta for paid plans.